Before she forwards a rollout document to her partners, Elena, who manages a mid-sized architecture practice, wants to know where its examples come from and whether lessons from very different companies could carry over to hers.

In "Deploying Claude across your organization," Anthropic's guide to deploying Claude Cowork, the examples have two origins. Some come from Anthropic's own finance, legal, sales and product teams. Others come from customers running Claude Cowork in production, including Thomson Reuters, Zapier and Jamf.

On her second question, the guide separates use cases from patterns. It says that the use cases are specific to Anthropic and other enterprises, but that the best practices and patterns are not. Elena should therefore expect the particular tasks to differ from her firm's and read for the practices behind them, which Anthropic says it hopes readers will find applicable to their own workflows.